A developer at a property-management software firm has started copying Claude's existing Slack channel settings into a Terraform file by hand, and fears missing one. Terraform can write that file instead.

Using Anthropic's Terraform provider, she starts with an `import` block that names the channel by its Claude Tag `slch_` ID:

```hcl
import {
  to = anthropic_beta_claude_tag_slack_channel.incidents
  id = "slch_011CZkZmRt4vNq8sHbYw2KdX"
}
```

Then she runs:

```
terraform plan -generate-config-out=channel.tf
```

Terraform writes a resource block holding the channel's stored settings to `channel.tf`. She reviews the generated settings and runs `terraform apply`. After that apply, she can delete the `import` block. This process keeps the stored settings of a channel that is already set up. It relies on the Claude Tag API, which is in beta and offered to Claude Enterprise organizations only.